**A returning user logged in with Claude again and approved different scopes. What happens to the link we already had?**

It depends on whether that second sign-in included offline access, the permission that lets your app keep its access. This is beta behavior for sign-ins that request only sign-in scopes.

With offline access, the user's sign-in connection (the lasting link between your OAuth app and their Claude account) survives under the same ID and adopts the new scopes. The earlier tokens end, though, so overwrite what you had stored and hold on to only the newest refresh token.

Without offline access, nothing about the existing connection moves. Its tokens stay as they were, and the refresh token you already stored remains the one to use.